**Where do I find current Claude API prices?**

*Question:* I'm putting together a cost estimate for a project on the Claude API. I have some figures saved in an old spreadsheet, and I opened the Claude Help Center expecting a table of rates to compare them with. Where should I actually be checking?

*Answer:* Check Anthropic's pricing page. The Claude Help Center article "How can I learn more about Claude API pricing?", dated March 16, 2026 and filed under Claude API and Console, Pricing and billing, lists no rates itself. It directs readers to the pricing page for the most up-to-date prices. Compare the numbers in your spreadsheet against that page, and base your Claude API estimate on what it shows.